**`createTable(...)` in the S&P Global tear-sheet skill**

`createTable(...)` is the docx-js helper that the S&P Global tear-sheet skill (repository anthropics/financial-services) requires for all tabular data in a company tear sheet: financial summaries, trading comps, M&A activity, relationship tables, funding history and the like. For M&A activity tables in the IB/M&A (investment banking) template, Claude is told to pass `{ accentHeader: true }`. Non-numeric tables such as relationships or ownership also render correctly, since only cells holding numeric values are right-aligned.

```javascript
// headers: string[], rows: string[][], options: { accentHeader?, fontSize? }
function createTable(headers, rows, options = {})

createTable(headers, rows, { accentHeader: true }); // M&A activity, IB/M&A template
```